**Checking how large a project document is**

The size of a project document can be read through the Claude API without downloading its text. The figure is a count of bytes in the UTF-8 encoded content, delivered as a number. To get it, send a request to the compliance endpoint `GET /v1/compliance/apps/projects/documents/{document_id}/metadata`, known as Get project document metadata, and take the value of `size_bytes` from the response.